**The working folder for an interview debrief**

A working folder is the folder on a user's machine that Claude Cowork is pointed at for a task. For an interview debrief it holds three inputs: the scorecard export (or pasted feedback), the role's competency rubric and the interview plan. Cowork reads these files and writes the finished debrief brief back to the same place. An example is `Hiring / Senior-PM-Growth / debrief`, containing `scorecards-export-ARivera.csv`, `competency-rubric.pdf` and `interview-plan.docx`.